**Q: How should build and test commands be laid out in CLAUDE.md, according to claude-md-improver?**

As a two-column table. The templates of the claude-md-improver skill, from the claude-md-management plugin in Anthropic's claude-plugins-official repository, give the Commands section of a CLAUDE.md file the job of documenting the essential commands for working with the project. The columns are Command and Description, and five placeholder rows cover installing dependencies, starting the development server, the production build, running tests, and linting or formatting code:

```markdown
## Commands

| Command | Description |
|---|---|
| `<install command>` | Install dependencies |
| `<dev command>` | Start development server |
| `<build command>` | Production build |
| `<test command>` | Run tests |
| `<lint command>` | Lint/format code |
```

Each angle-bracket placeholder is replaced with the project's real command.